august, a Claude connector for research with digital twins (models of users trained on a company's data), suggests two starter prompts in its listing that work at the level of a group. One starts a focus group: "Run a focus group on our new onboarding flow and show me where the segments disagree". The other sends a survey: "Survey trial users on the one feature they went looking for and could not find".